**The static HTML branch of the webapp-testing decision tree**

The decision tree in Anthropic's webapp-testing skill opens with one question about the user's task: is it static HTML? When the answer is yes, Claude reads the HTML file directly to identify selectors, the expressions that pick out elements on the page. If that succeeds, Claude writes a Playwright script using those selectors. If reading the file fails or gives an incomplete result, the page is handled as a dynamic web app instead.